"Do I have to redo every cell?" Marcus coordinates admissions for a coding bootcamp, and he has just spent ten minutes tallying rows in his applicant export. He had asked Claude Opus 5.5 to build a workbook from that file, including a signal audit tab that shows which screening criteria predict success. He chose one figure, the success rate behind his strongest signal, and counted it himself from the raw records. His number and the workbook's number agree.

He doesn't need to repeat the exercise for each criterion. When a hand count from the raw export rows matches the figure in Claude's signal audit, the rest of that tab can be relied on. The count has to come from the original rows in the export, and it should happen before any screening step changes. Marcus has met both conditions and can move on to deciding which criteria to keep.